**Is Docker the only way vsql-install-server sets up VillageSQL, and how do I know the install worked?**

Docker is one of three install paths; the others are the installer and source. The vsql-install-server skill, included in the VillageSQL Skills plugin in the Claude marketplace, aims to get a working VillageSQL server (MySQL with extensions) on your machine and to prove that it works. After choosing an install path, it starts the server and connects to it. It then loads a bundled extension and calls one of that extension's functions.